Older installs of an MCP tunnel in Claude Enterprise follow a different route for identifying their certificate authority (CA). When the release number is below 3.0.0, don't revoke a single certificate while the CA's fingerprint is still unknown to you, since revoking a CA that is in use makes that install's requests fail right away. The fingerprint for such a release comes from a request to your Anthropic account team.